"AI Fluency for small businesses" is a Claude Academy course in which learners draft an AI use policy for their own business. The policy is meant to be short and honest, and it addresses transparency, accountability, and concerns about AI dependency. Learners also apply the full 4D Framework (Delegation, Description, Discernment, and Diligence) to a real task taken from their own business operations.